The guide "Deploying AI from pilot to production" is a practical blueprint that Anthropic put together with Accenture and introduced on September 14, 2026. It is meant to help CIOs and technical leaders get AI programs from pilot into production. The guide draws on what Anthropic has observed in enterprise deployments built on Claude and on what Accenture has seen in the implementations it has guided across industries and geographies.